While cleaning up an old deployment server, Hamid found a Claude API key in a configuration file with no comment about its owner or purpose. He wants to work out which of the organization's keys it is.

The List API Keys endpoint of the Claude API, `GET /v1/organizations/api_keys`, gives him something to compare against. In Anthropic's example response, the key value appears only in abbreviated form, in a field called `partial_key_hint`:

```json
"partial_key_hint": "sk-ant-api03-R2D...igAA"
```

The hint shows some opening characters, an ellipsis and some closing characters. Hamid can compare the start and end of the string he found with each hint, then read `name`, `created_by` and `status` on a matching record. The example response contains no field with the full key value.